Data collected by a Tres Finance commit may not be ready right away, since this on-chain collection job runs asynchronously. Balance validation against DeBank, the next step in onboarding, therefore waits for the user to opt in. Once the success or error report is done, Claude is to mention validation as a suggestion and must not launch the `tres-asset-balance-validation` skill automatically. The instruction is part of `tres-data-collection-commit`, the skill in the TRES Finance plugin for Claude Code that covers step 2 of the onboarding flow.